`output_format` was removed as a parameter of `beta.messages.create()`, `beta.messages.count_tokens()` and batch request params in the Anthropic Python SDK v1. Its replacement for structured outputs is `output_config`, with the JSON schema placed under the `format` key. As an alternative, the `beta.messages.parse()` helper still takes `output_format=` with a class, builds the schema and parses the result. `Order` below is the application's model class.

```python
client.beta.messages.create(
    ...,
    output_config={"format": {"type": "json_schema", "schema": Order.model_json_schema()}},
)

client.beta.messages.parse(..., output_format=Order)
```